`low`, `medium` and `high` effort gave these ranges over three runs of Anthropic's sweep on Claude Opus 5.5. Effort is the Claude API setting for the tokens that Claude spends on a response.

| Level | Output tokens | Thinking tokens |
| --- | --- | --- |
| `low` | 468–495 | 14–16 |
| `medium` | 540–569 | 77–97 |
| `high` | 450–578 | 19–116 |

The prompt asked for a microservices recommendation in under 200 words. A different prompt or model will produce different counts.